It is late in an on-call shift, and a site reliability engineer needs to see how one user is registered in a Workspace. He has a terminal open and no wish to write a program for a single lookup.

One curl command against the Claude API's Get Workspace Member endpoint does the job. He sets three shell variables first: `WORKSPACE_ID` for the Workspace, `USER_ID` for the user and `ANTHROPIC_API_KEY` for the key. Then he runs:

```bash
curl https://api.anthropic.com/v1/organizations/workspaces/$WORKSPACE_ID/members/$USER_ID \
    -H 'anthropic-version: 2026-10-21' \
    -H "Authorization: Bearer $ANTHROPIC_API_KEY"
```

The two IDs go in the URL path, the `anthropic-version` header is optional, and the `Authorization` header carries the key as a bearer token. A 200 response holds a `WorkspaceMember` object in JSON.